Supermetrics, the marketing data company behind a Claude connector for marketers, put accuracy and consistency first in every round of its model testing. Its reason was the cost of an error: a wrong number in a client report is expensive, because someone spends real budget on it. Anthropic's case study on Supermetrics notes that this same risk had kept many agency teams from trusting AI with client-facing work.